Amara runs Claude Code workflows whose agents often pause for ten or fifteen minutes while a slow build finishes. She wants their cached prompts to last through those pauses, and she wants a control aimed at that side work specifically.

The prompt cache TTL is how long cached prompt content stays available. `CLAUDE_CODE_SUBAGENT_PROMPT_CACHE_TTL` chooses it for requests outside the main conversation, such as subagents, workflows, and background work. Claude Code accepts exactly two values, `5m` and `1h`, so something like `30m` isn't an option. For her long pauses, Amara chooses the hour:

```bash
export CLAUDE_CODE_SUBAGENT_PROMPT_CACHE_TTL=1h
claude
```

There is a cost to weigh, because the API bills 1-hour cache writes at a higher rate. The variable requires Claude Code v2.1.242 or later.